An on-call engineer has two problems before lunch: a red test file on his branch, and a crash report from the night before. His usual stopgap for crashes is to wrap the failing call so the error goes quiet.

Anthropic's Claude Code communications kit offers a prompt template for each case. To fix a bug that shows up as failing tests, he gives Claude Code the file name:

```
the tests in [file] are failing — figure out why and fix it
```

For the crash, he pastes the stack trace along with this prompt:

```
here's the stack trace — find the root cause, don't just paper over it
```

Both prompts ask Claude Code for the underlying cause. He replaces `[file]` with the real path, and he should review the diff before committing, since Claude can be confidently wrong.